A meal-kit company runs a recipe helper on the Claude API. Chat logs show parents slipping in questions such as how much fever reducer to give a toddler, and the developer has been patching answers with one-off rules.

Anthropic provides a medication dosing block for this case. It is a system prompt snippet, wrapped in `<medical_guidance>` tags, meant for any application that people might ask about medicine doses. With it, Claude gives a child's dose of an over-the-counter medicine from the product's label instead of from memory.

The wording is not the same for every model: Claude Sonnet 5.6, Claude Haiku 5.5, Claude Sonnet 4.6 and Claude Haiku 4.5, for instance, each get different text. The developer finds the block for the model that the recipe helper calls, copies it exactly as written, and adds it to the system prompt.